**Checklist, please: a tool for Claude to message users during async work.**

Two items, for async tools on the Claude Messages API.

1. **Declare it in `tools` on the first request.** The wait tool follows the same rule.
2. **Add system prompt instructions.** Tell Claude to use the tool when it reports on one call before calling `wait` for another, and to reply in ordinary text when no call is running.

The tool is needed because a report written before a `wait` call is text before a tool call. On some models that text can come back as a `thinking` block, which is empty at the default `thinking.display`. With both steps done, your application is more likely to receive the report, though Claude can still write text and then call `wait`.